A user facing a large spreadsheet in Claude Sheets can have Claude lead them through it one step at a time. Anthropic's changelog describes the feature this way: "Get a step-by-step tour of a large sheet from Claude." These tours are called walkthroughs, and they were announced alongside connected sheets, dynamic sheets and custom visuals when Claude Sheets became generally available.